**Q: Roadmap change vs. scope adjustment: same thing, or not? Asking about the roadmap-update skill in Anthropic's product-management plugin.**

They are different, and the skill advises keeping them apart. A "roadmap change" is a strategic reprioritization: the plan's priorities shift. A "scope adjustment" is normal execution refinement, the ordinary tuning that happens while a team carries out its work. The distinction appears among the skill's advice on avoiding roadmap whiplash, next to its recommendations to set a threshold for change and to batch updates monthly or quarterly unless something is truly urgent. Refining how a planned item gets delivered falls on the scope adjustment side, while reordering strategic priorities counts as a roadmap change.